Swift LSP is a plugin for Claude Code that appears in the Claude plugin marketplace. It connects Claude Code to SourceKit-LSP, Apple's language server for Swift, so that Claude Code has code intelligence when working in Swift projects. The marketplace listing describes it as the "Swift language server (SourceKit-LSP) for Claude Code, providing code intelligence for Swift projects."